Plasmids, viral vectors, and other materials developed by the global research community are kept in a nonprofit repository that has its own plugin in the Claude marketplace. The repository is Addgene, and that description of its nonprofit status and its holdings comes from the marketplace listing for the Addgene plugin.